The chief operating officer of a bank is weighing how much of her support and back-office workload a software agent could take on. She also wants to know whether any such tool is described as fit for a bank at all.

Gradient Labs, a company that builds AI customer support for financial institutions, speaks to both questions. Anthropic's case study on the company lists what it achieves with Claude. One item is the flexibility to automate almost 80% of tasks within customer support and operations functions. Another is an AI Agent platform that is safe and compliant to work in regulated banks. The "almost 80%" figure is a share of tasks that can be automated. It is separate from the 80-90% resolution rate that the same case study reports, which concerns queries handled end to end without human intervention.